A member's Claude app can send a chat or session tag value that isn't among the values the tag has. Finding the person to ask for the correct one takes a follow-up request to Claude Platform's Usage and Cost Analytics API (beta header `analytics-usage-cost-2026-08-24`): replace the tag grouping with a grouping by `actor`, and use the row's displayed text as the filter. The rows that need this follow-up are the ones whose `tags.claude_apps` value begins with `anthropic:unknown`.